Priya leads a small web team and wishes her terminal assistant could show a little panel with buttons, or keep a status line visible while she types. She wonders whether Claude Code can be extended that way or only through instructions written in text.

The anthropics/claude-code-playground GitHub repository has a name for this kind of extension: a mod. A Claude Code mod is a plugin that comes with a hooks module. Mods can do two things. They can alter what Claude Code does, and they can draw their own user interface, for example a pane with buttons or a line above the prompt. Both of Priya's ideas match those examples. She can see working ones in the repository's `claude-code/mods/` folder, where `blast-radius` shows Proceed and Cancel buttons and `token-weather` draws above the prompt.